Claude Sonnet 5.6 and Sonnet 5.5 run safety classifiers on every request, and these checks can stop a response that is already underway. A block of this kind, called a midstream block, is billed. The charge covers the request's input tokens together with the tokens that streamed out before the block happened. Each part is priced at the rates of the model that produced it, so the partial output isn't free just because the response was cut off.